**Where mechanisms, use cases, caveats, and fixes go in a cookbook**

An author who wants to warn readers about caveats, failure modes, or constraints in a Claude cookbook notebook can put them under Limitations & Considerations. Common issues and solutions belong under Troubleshooting. A short account of the underlying mechanism fits How It Works, while appropriate use cases and contexts go under When to Use This. All four headings are optional, as defined by the cookbook-audit skill in the anthropics/claude-cookbooks GitHub repository.